Was the encryption setup changed, or was the key merely used? The answer decides where to look. Use of the key by Anthropic, meaning key operations, can be recorded in your cloud's audit log. A change to how your organization has configured customer-managed encryption keys (CMEK) appears in a different place, one that leaves key operations out: Anthropic's Compliance API Activity Feed.